**I spend half my morning clicking through ShipHero just to see where things stand. If I add the ShipHero MCP plugin to Claude, what can I actually ask it to check for me?**

Several kinds of lookup are covered. Through ShipHero MCP, Claude can find inventory by SKU, go through the orders that haven't been fulfilled yet, and investigate holds. It can also track shipments and check on both purchase orders and returns. In practice, you could give Claude a SKU and ask for its inventory, then ask it to review your unfulfilled orders and look into any holds. These are checks on warehouse activity. Changing things in ShipHero, such as adjusting inventory, calls for the plugin's optional write access.